**Walk me through one concrete case, mode on versus off?** *Say our script uses the Claude Tag API to switch Claude off in #releases, and then Dana opens claude.ai and switches it on.*

The outcome depends on Claude Tag read-only mode, the organization setting that limits manual changes to Claude Tag.

- **Mode on:** claude.ai refuses Dana's change, so Claude stays off in #releases as the script left it.
- **Mode off:** Dana's change takes effect. Claude remains on in #releases until your pipeline sets the value again.

With the mode on, the refusal would apply even if Dana were an organization owner. The Claude Tag API that your script calls is in beta and is offered to Claude Enterprise organizations only.